**The API took my org-chart schema without complaint, so recursion through `#` is supported, yes?**

*Claude Sonnet 5.5, with this shape:*

```json
{
  "type": "object",
  "properties": {
    "name": { "type": "string" },
    "reports": { "type": "array", "items": { "$ref": "#" } }
  },
  "required": ["name", "reports"],
  "additionalProperties": false
}
```

Acceptance doesn't mean it works. `"$ref": "#"` is a reference to the root schema, and yours sits outside `$defs` and `definitions`. On Claude 5.5 and earlier models, Sonnet 5.5 included, the structured outputs API accepts a root reference in that position, but Claude can't nest a value there. The output holds an empty or invalid value at that spot, and no error is raised. Check what came back under `reports` instead of trusting the successful status.